A landscaping firm's intranet passes uploads through an old relay service that strips folder names from attachments. A developer sending the files of a planting-schedule helper for Claude through it wonders how to package them.

The create call of the Plugins API for Claude Enterprise organizations, `POST /v1/organizations/plugins`, accepts content in `files[]` in two ways. The first is one `.zip` or `.plugin` archive. The second is one part for each file, where the part's file name is that file's path within the plugin, for example `.claude-plugin/plugin.json`.

The second way depends on those paths surviving. The relay would deliver the manifest as plain `plugin.json`, and a manifest sent under its base name alone is not found. Wherever a file's path cannot be set, the plugin should go up as one archive. Both forms need an Enterprise Admin API key with the `write:plugins` scope.